A refused request to Claude Fable 5 did not have to be a dead end at the model's June 9, 2026 launch. Safety classifiers checked both the incoming request and the response being generated, and the Messages API signaled a decline with `stop_reason: "refusal"`. Except on the Message Batches API, where it was unsupported, an opt-in feature could re-run such a request on a different model, charged at that model's rates. Offered in beta on the Claude API and Claude Platform on AWS, it was the `fallbacks` parameter.